# A Clinic Semester with Claude for Law School Clinics: A Timeline

Claude for Law School Clinics, the `legal-clinic` plugin from Anthropic's claude-for-legal repository, has 13 skills. Placing them along a semester shows when each is used.

**Setup.** The professor runs cold-start-interview once and can use build-guide to write a guide per practice area. The interview asks which of three supervision models applies: a formal review queue, where client- or court-bound output waits for logged professor approval; configurable flags with informal review and no queue; or lighter-touch, where standard labels go on everything and supervision happens through existing case rounds and one-on-ones. The README keeps this open because some clinics want a hard gate and others consider it overly prescriptive.

**Day one.** The README notes that clinics rebuild from scratch every semester and that new students need weeks to learn procedures, tools and practice-area basics. `/ramp --card` produces a one-page handout for the first day, covering commands, what Claude can and can't help with, and verification habits.

**Before the first real case.** Students run `/ramp`, which reads the clinic handbook uploaded at setup and teaches it interactively. Its low-stakes exercises are a fake intake, a practice draft and a research roadmap.

**During casework.** Students work with client-intake, draft, memo, research-start, status and client-letter, while deadlines and client-comms-log track dates and communications. A professor who picked formal review uses supervisor-review-queue. Two deprecated skills now redirect: `form-generation` goes to `/draft`, and `plain-language-letters` goes to `/client-letter` plus `/status client`.

**End of semester.** The semester-handoff skill writes offboarding memos and is the mirror of `/ramp`.